**Settings and `CLAUDE.md` files in a shared Claude Agent SDK container**

`CLAUDE.md` memory files and settings are read from the filesystem by the Claude Agent SDK as its default behavior. This matters when one container is shared by several tenants, meaning separate customers or users of your service. Because their sessions run over the same filesystem, those files can carry one tenant's context into a session that belongs to a different tenant. A shared container therefore needs explicit isolation steps in place of the defaults.